A tool call from claude.ai never shows up in the logs of a robotics startup's private firmware-build server. To decide where to look, the developer wants the list of hops a call makes.

The startup uses a Claude Enterprise MCP tunnel to reach that Model Context Protocol (MCP) server. The link begins inside the startup's network: the tunnel client, `tunnel-client`, connects out to Anthropic and keeps that connection open. When a member uses the connector, the call travels like this:

1. Claude sends an encrypted request to the tunnel client.
2. The tunnel client passes it, still encrypted, to the proxy, `mcp-proxy`.
3. The proxy decrypts it, finds the matching route and forwards the request to the MCP server.
4. The response goes back the same way, through the proxy and the tunnel client, to Claude.